# Four misconceptions about system prompts and tools in a message thread

Message threads are a beta feature of the Claude Messages API. A create request (`"thread": {"type": "create"}`) stores a conversation for a short time, and continue requests append new messages to it. The handling of `system` and `tools` is easy to get wrong.

**"Repeating the same system prompt each turn is harmless."** It is not allowed. `system` and `tools` appear once, on the create request, and a continue request that includes either gets a 400.

**"A cache breakpoint on a tool can be added later."** Any `cache_control` placed on `system` or `tools` travels with them, so it too is set only at creation.

**"A running thread can take an edited prompt."** An existing thread cannot take new values. Start another thread by sending the complete conversation, with the revised `system` or `tools`, as a create request.

**"The saved history can always be resent untouched after such an edit."** That is unsafe on these models:

- Claude Fable 5.2 and Claude Fable 5.1
- Claude Mythos 5.2 and Claude Mythos 5.1
- Claude Opus 5.6 and Claude Opus 5.5
- Claude Sonnet 5.6 and Claude Sonnet 5.5
- Claude Haiku 5.5

With them, a different `system` or `tools` value makes the earlier `thinking` and `redacted_thinking` blocks invalid, and the create request can be rejected with a 400. To prevent that, send the history with every block of those two types removed. The trade-off is that the model, Claude Opus 5.6 for instance, then writes its answer without the reasoning those blocks held.